Anthropic's article "How Outtake built a cyber investigator on Claude" (July 22, 2026) lays out the process attackers typically follow against a company: weaponize public data → build impersonations as lures → exploit internal systems. First they harvest publicly available information about the organization, its executives, and its employees. Next they turn that intelligence into bait, such as a fake website with a fraudulent login page. Finally they use the access gained to get inside the perimeter. The article says AI has accelerated this process.